Dele's finance script keeps retrying a request that should give an agent the file `Q3 report.xlsx`, and each attempt returns a 400 error. The request is the beta Create Session call for Claude Managed Agents on Amazon Bedrock, with an `s3_object` resource that copies one S3 file into the sandbox. Its `s3_uri` has the form `s3://bucket/name` or `s3://bucket/folder/name`, with no trailing `/`, up to 1024 bytes in total and 255 bytes per name after the bucket.

Each folder name must begin with an ASCII letter or digit and contain only ASCII letters, digits, `.`, `_` and `-`. An object name that follows the same rule is accepted; other names can fail with a 400 error, as this one with its space does, and retrying does not help. Dele copies the object to `Q3-report.xlsx` and sends `s3://finance-files/reports/Q3-report.xlsx`.